Next quarter's budget is due, and the finance administrator at a logistics firm needs to know how much the engineering team could spend each month on the Claude API. He has heard engineers talk about caps on request speed, but he assumes the cap on money is a separate matter that stays fixed all year.

The two caps share one source. A Claude API organization's usage tier determines its rate limit and also its monthly spend limit. The tier rises automatically from Tier 1 to Tier 4 as the organization reaches certain thresholds while using the API, and the monthly spend limit increases as it progresses through those tiers. His forecast should therefore allow for a higher ceiling if the firm moves up a tier. The tier that applies today is shown at Settings > Limits.